Snowflake is the subject of an Anthropic customer case study titled "Snowflake powers enterprise data intelligence with Claude." The case study lists Snowflake as a large software company in North America and names the Claude Platform as the product it uses. It describes how Snowflake enables enterprises to use Claude to gain improved insights from both structured and unstructured data while maintaining rigorous security standards.